When earnings change the thesis on a company, its discounted cash flow (DCF) model may need to be rebuilt. That job is handed to `model-builder`: the request reaches it through `scripts/orchestrate.py`, which routes it as a new steering event. The message that starts this is a `handoff_request`, emitted by the Earnings Reviewer managed-agent template in Anthropic's `anthropics/financial-services` GitHub repository.